Feeding financial news into AI, trading and analytics systems is the purpose stated for a Claude marketplace plugin whose output, by the vendor's account, comes in a structured, machine-readable form. The vendor says the result is event-driven intelligence that scales and is drawn from its global newsroom. That vendor is MT Newswires, and the delivery mechanism is its MCP server.